Synthesize-research, the user research skill in Anthropic's product-management plugin, warns Claude against producing too many themes when it groups observations from interviews, surveys and feedback. It calls this a temptation to resist, and it puts numbers on the preference: "5-8 strong findings are better than 20 weak ones."